**Q: I'm new to the Claude Code sandbox. Can commands Claude runs in there read my SSH keys or AWS config?**

By default they can't. The setting `sandbox.credentials.preset` decides whether sandboxed commands may read common credential locations like `~/.ssh` and `~/.aws`. It takes a string, and its default, `"standard"`, hides those locations. You set it in user settings or managed settings, and it needs Claude Code v2.1.341 or later.

Two exceptions apply to `"standard"`. A `filesystem.allowRead` entry can reopen one of the hidden locations, and some Claude Desktop sessions keep the locations readable even when you have set `"standard"` explicitly. The other value, `"none"`, leaves them readable.